A consultant inherits a utility company's outage-report summarizer and is asked to reduce what it spends on Claude. She starts ranking savings ideas, then notices that she never checked where the code sends its requests.

That question belongs at the start of a Claude cost-optimization pass, as part of establishing scope. The code may target any of six platforms:

- the first-party Anthropic API
- Claude Platform on AWS
- Claude Models on Google Cloud (Anthropic managed)
- Bedrock
- Vertex
- Foundry

Feature availability varies among them, so the target platform filters which cost levers are on the table at all. The consultant determines the platform from the request or the repository, asks the client if neither answers it, and ranks only the levers that the platform offers.